**Lab exercise: fetch one report from the Claude Code Analytics API**

*Aim.* Make a successful cURL call for daily Claude Code metrics and explain what every part of the call does.

*Prerequisites.* You belong to a Claude Console organization on the Claude API, for which the Claude Code Analytics API is free. The organization has access to the Admin API. An organization admin has created a Console Admin API key on the Claude Console's Admin keys page (https://platform.claude.com/keys/admin-keys), and you have stored it in the shell variable `ANTHROPIC_ADMIN_KEY`.

*Task 1.* Run the request:

```bash
curl "https://api.anthropic.com/v1/organizations/usage_report/claude_code?starting_at=2025-09-08" \
  -H "anthropic-version: 2026-10-21" \
  -H "x-api-key: $ANTHROPIC_ADMIN_KEY"
```

*Task 2.* Label the four parts. The endpoint is `https://api.anthropic.com/v1/organizations/usage_report/claude_code`. The query parameter `starting_at` holds a date, `2025-09-08` in this case. The `anthropic-version` header is set to `2026-10-21`, and `x-api-key` carries the Console Admin API key.

*Task 3.* From memory, list the six things that the API measures daily for each user. The answer is sessions, lines of code, commits, pull requests, tool acceptance and estimated cost by model.

*Task 4.* A classmate proposes reusing `ANTHROPIC_ADMIN_KEY` to get chat and project adoption numbers from the Claude Enterprise Analytics API. Explain why the plan fails. The answer is that a Console Admin API key (`sk-ant-admin01-...`) cannot call that API. It needs an Analytics API key, an Enterprise Admin API key with the `read:analytics` scope that is created in claude.ai rather than in the Claude Console.